A research-assistant product built and tested in English is about to open to universities in Spain, Kenya and Nigeria. Its developer uses Claude Fable 5.2 and Claude Opus 5.6 and asks how far each one's performance drops outside English.

Anthropic's zero-shot results on Global-MMLU, a 42-language extension of the MMLU test set, express each language as a percentage of the same model's English score, measured with adaptive thinking at `max` effort. Across the 14 non-English languages reported:

| Model | Lowest | Highest |
| --- | --- | --- |
| Claude Fable 5.2 | 98.5% (Yoruba) | 99.8% (Spanish) |
| Claude Opus 5.6 | 97.2% (Yoruba) | 99.6% (Spanish) |

Each model stays within 3 points of its own English baseline. Since those baselines are separate, the two rows show language spread inside each model and do not rank one model above the other.